**Q: A client sent me a screenshot of their account and parts of it are hard to read. I've heard Claude for Financial Advisors flags fields like that instead of filling in a likely value. Is that so?**

That is how `statement-extract` is described. This component of the Claude for Financial Advisors plugin reads one account statement, export, or screenshot and returns its accounts and holdings as a normalized record. Every unreadable field in that record is marked rather than guessed, so the illegible parts of your client's screenshot show up as marked fields. A screenshot is an accepted input alongside statements and exports, and each read covers one document.